Running customer retention for an online pet-food shop, Leo does two things constantly: he groups customers into lists for targeting, and he digs through past exchanges to see what customers have said. He asks whether Claude's link to his HubSpot account reaches either area.

Both appear among the tools, or named functions, of the HubSpot integration for Claude in the Claude marketplace. For segments, meaning groups of records, there are two:

- `manage_segment`
- `query_segments`

For communications, there are three:

- `search_communications`
- `search_conversations`
- `get_conversation_channel_metadata`

When Leo writes these down for his team, he should note that `manage_segment` is singular while `query_segments` is plural. All five come with the same integration, which brings HubSpot customer context into Claude.